Handed a key by a colleague, a contractor for a veterinary clinic chain starts building a directory of group members from Claude's Compliance API. The key authenticates, yet the call returns a 403 `permission_error` saying that it needs one of `read:compliance_user_data` or `read:org_audit`.

The scope (key permission) `read:compliance_user_data` covers the chats, messages, files, artifacts, projects, sessions, organization users, user preferences and group-members endpoints. The key's prefix points to one of two common causes:

- `sk-ant-api01-...` is a Compliance Access Key, and it was created without that scope.
- `sk-ant-admin01-...` is a Console Admin API key. One created on the Admin keys page in the Claude Console can't hold that scope.

In both cases the contractor needs a Compliance Access Key created in claude.ai with `read:compliance_user_data` selected, because an existing key's scopes cannot be extended.